**Q: Can someone paste a curl command for listing a compliance role's permissions in the Claude API? Not sure where the key goes.**

The compliance API key goes in the `Authorization` header as a Bearer token. This calls the List Compliance Role Permissions endpoint:

```bash
curl https://api.anthropic.com/v1/compliance/organizations/$ORG_UUID/roles/$ROLE_ID/permissions \
    -H 'anthropic-version: 2026-10-21' \
    -H "Authorization: Bearer $ANTHROPIC_COMPLIANCE_API_KEY"
```

Set three shell variables before running it. `ORG_UUID` is the organization UUID, `ROLE_ID` is the role's tagged ID (for example `rbac_role_abc123`), and `ANTHROPIC_COMPLIANCE_API_KEY` is your compliance API key. The command also sends the `anthropic-version` header with the value `2026-10-21`.